A ski resort's lift-status server lives on a network segment whose addresses fall outside the standard private blocks. To let Claude reach it, a developer plans to list just that one segment as permitted, although the lodging and rental servers already work from `10.x` addresses.

That plan would drop those two servers from what's allowed. The proxy of a Claude Enterprise MCP (Model Context Protocol) tunnel allows the RFC 1918 private ranges by default. When a route, a name mapped to an internal server, uses an address outside the allowed ranges, add the narrowest range that covers it to `upstream.allowed_ips`. The list replaces the default, so it must also include the ranges that the other servers use.

The developer lists the lift segment plus the lodging and rental ranges. The setting goes under `gateway.config` in chart values, or in `config/mcp-proxy.yaml` on Docker Compose.